The claude-desktop-buddy README gives two fixes for when discovery in the Claude desktop app's Hardware Buddy window isn't finding the stick, meaning the M5StickC Plus board that runs the desk pet firmware. The first is to make sure that the stick is awake, which any button press does. The second is to open the stick's settings menu and check that bluetooth is on.